**I'm fairly new to MongoDB, and a coworker told me the MongoDB plugin for Claude can help with tuning queries and writing code, not only looking around in my data. Was she right about that?**

She was right, going by the plugin's listing in the Claude plugin marketplace on claude.com. The listing for the MongoDB plugin names seven uses. Three of them concern working with the database itself: connecting to databases, exploring data and managing collections. Query optimization, which your coworker mentioned, is listed as well. The remaining three relate to development work: generating reliable code, implementing best practices and developing advanced features. The listing closes that list with "and more," so it does not present the seven as exhaustive.